Marcus directs a podcast network and has Claude working in several of his shows' channels through Claude Tag. The work gets done, but questions reach him one by one all day, and many are open-ended enough that he has to think each through from scratch.

This is a predictable stage. Once Claude Tag is running ongoing work, with several tasks going at once, the person's attention is the limit. Two requests to Claude protect it. First, ask Claude to group its questions. Second, ask it to bring each decision together with what it recommends.

Marcus can post something like this in each channel: "Collect your questions and bring them to me grouped twice a week. For every decision, tell me what you recommend." He still makes the calls, but he handles them in batches and starts each one from a proposal he can accept or change.